**`/schedule` for adding a GitHub trigger**

The `/schedule` command in the Claude Code CLI can attach a GitHub trigger to an existing cloud scheduled task (formerly a routine, in research preview). This path requires Claude Code v2.1.225 or later, and the Claude GitHub App must be installed first from https://github.com/apps/claude. Then describe the trigger:

```text
/schedule add a GitHub trigger to my nightly review for pull requests opened in acme/webapp
```

When Claude adds the trigger, it replies with a link to the task that the trigger fires.